**Q: Once Claude starts writing, I want the text to come out quicker. I assume any model with a higher tokens-per-second rate finishes sooner?**

That assumption can fail: a model that writes faster can still finish later if it has to write more. On the Claude API, two levers speed up output once it starts. You can turn on fast mode for Opus 5.5, or move jobs that need little reasoning to a smaller model. The model switch only pays off as long as it doesn't result in more text being written. Measure time to last token, the time to get the entire final response, along with output tokens per second.